How many people a change is likely to touch can decide which version number it ships under. For the official C# client of the Claude API, an incompatible change that nearly all users are not expected to feel in real use does not have to wait for the next major version, and may come out in a minor one. This low-impact case is one of two exceptions that the Anthropic C# SDK (NuGet package `Anthropic`) makes to Semantic Versioning. The other covers public internals that are not intended or documented for external use.